Three items are left over after an office manager at a landscaping company compares processor payouts with QuickBooks. One has the right amount but lands four days apart, one payout appears nowhere in the books, and one bank deposit has no payout behind it.

The month-end-prep skill in Anthropic's Small Business plugin has a flag for each in its reconciliation logic:

- DATE_MISMATCH applies when the amount matches within USD 0.50 but the date does not. It is usually a timing difference and low priority.
- MISSING_IN_QB applies when a processor deposit is not matched at all.
- UNMATCHED_DEPOSIT applies when a QuickBooks deposit matches no processor record. It may be ACH, a check or other income.

A match allows dates at most 2 days apart, so the four-day item gets DATE_MISMATCH. The absent payout gets MISSING_IN_QB, and the extra deposit, perhaps a client's check, gets UNMATCHED_DEPOSIT.